**Q: Of all the deal documents I could hand the integration-management skill, which one matters most, and why?**

The full purchase agreement. The integration-management skill, the post-closing M&A tracker in the corporate-legal plugin of Anthropic's claude-for-legal repository, calls it the ideal input and says it produces the most complete tracker. Two parts of the agreement explain this: the Required Consents schedule and the post-closing covenants section, which the skill treats as the authoritative source for hard deadlines and legal obligations.

You can upload the agreement or give a connected document path. During `--init`, the skill has Claude read five things from it: the post-closing covenants, the Required Consents schedule, the survival periods, the escrow terms and the earn-out provisions.